**How content from an earlier session can reach the inference provider**

Text from one conversation can travel to your inference provider as part of a different conversation in Claude Desktop on third-party (3P). This happens because Claude may read the user's other chats and tasks on the same device with no approval prompt, and the material it reads becomes part of the conversation in progress. Claude gets that material from either a search or a list of tasks, though the list is all it has before version 19.56994.0. Neither route extends to Code sessions. The capability is called access between chats and tasks.